An engineer is writing an internal helper so that several teams at a catering-software company can start customer approvals. Her draft exposes every request field as an option, and she wonders which ones callers should really choose.

In Claude Platform OAuth (beta), four parameters of the pushed authorization request (PAR), posted to `https://auth.claude.com/v1/oauth/par`, have one value each and can be constants:

```
response_type=code
code_challenge_method=S256
connection_type=organization_shared
connection_auth_target=platform
```

`organization_shared` means that an administrator approves the connection for a whole organization. `platform` means that the connection's requests route to the owner of the OAuth app. Values such as `redirect_uri`, `state`, `code_challenge` and `user_profile_id` remain inputs. Sign-in requests follow "Sign-in scopes, tokens, and claims" wherever its rules differ.